Notion uses Claude Managed Agents, Anthropic's suite of APIs for building and deploying agents, to let teams hand work to Claude inside their workspace. According to Anthropic's September 28, 2026 post, engineers use it to ship code, while other employees use it to produce websites and presentations. Dozens of tasks can run in parallel while the team works on the results together.